Anika, a DevOps engineer, doesn't want Claude's coding component updating itself in the background on her team's Linux servers. Her plan is to add an environment variable to every user's shell profile on every server.

For SSH remote sessions she can skip that work. Her team uses Claude Desktop on third-party (3P) from the offline installer. In an SSH remote session, the app puts the remote server and the Claude Code engine on the host, and it starts the engine with `DISABLE_AUTOUPDATER` set to `1`. That value turns off the engine's background updates.

The engine's version comes from the desktop app: the Claude Desktop version determines the version of both the engine and the remote server. If Anika's administrator also sets `disableAutoUpdates`, both programs change on the hosts only when a new installer is distributed.